Lucia oversees two projects: one system is being rewritten module by module, and another is being rebuilt as services. In the rebuilt one she finds no notes file of the kind the first project has, and she fears the work never finished.

The Code Modernization plugin for Claude Code marks completion differently for these stages. In the transform stage, each `modernized/$system/<module>/` folder should have tests, and `TRANSFORMATION_NOTES.md` is its completion marker. In the reimagine stage, output goes to `modernized/$system-reimagined/` with per-service acceptance tests, and the completion marker is the `CLAUDE.md` handoff. Reimagine does not write `TRANSFORMATION_NOTES.md`, so its absence there is expected. (`$system` is the system's name.) The `modernize-status` command checks each stage for its own marker, and Lucia should look for `CLAUDE.md` in the rebuilt system.